Problems with Cloud Storage signed URLs and large Go module downloads in Claude Tag aren't confined to Google Cloud connections under federated agent access. An **Allowed websites** list that covers Cloud Storage, for example through `*.googleapis.com`, brings the same two limits (current behavior, may change). Where Cloud Storage isn't needed, naming just the required Google API hosts is the fix. The item affected in this way is a connector with a Google service account key.